**Organization access to MCP App entry points**

Organization access is one of the conditions for global entry points, the tool marks that let Claude list MCP Apps on the Artifacts page. The user's organization must have access, or the apps don't appear. A developer can test their own organization by refreshing the connector's tools list and then reloading Claude on the web. If none of their apps is listed even though all the other conditions are met, the organization may not have access.